**Fast mode and quality on Claude Fable 5.2**

Fast mode for Claude Fable 5.2 is, according to Anthropic, the same model running with a faster setup. Anthropic draws a direct conclusion from this in its November 9, 2026 announcement: "It's the same model with a faster setup, so quality doesn't change." By the company's account, Fast mode raises output speed by as much as 2.5 times without switching to a different model.